Which new features can be switched on now, and which controls come with them? A systems manager at a retail chain has that question from his boss, along with a request for setup instructions. Anthropic's webinar "Claude Rearview Roadmap Review: December 2026," scheduled for December 17, 2026, from 1:00 to 2:00 PM PT, was announced to cover these points. Attendees were to learn which recent launches are ready to turn on and the admin settings that come with them. The session was also to go through what changed in three areas: Claude apps, enterprise controls and the Claude Platform. For the instructions his boss wants, Anthropic said the webinar would show where to find setup guides for everything it covered.